**Do the permissions go beyond encrypt and decrypt?**

*I approve AWS policy changes. For the workspace-restricted Anthropic CMEK statement, which principal is trusted and which KMS actions are allowed? I expected `kms:*`.*

Only two actions are allowed. The workspace-limited `AllowAnthropicCMEKCrypto` statement for Anthropic CMEK (customer-managed encryption keys) on AWS KMS grants `kms:Encrypt` and `kms:Decrypt` to one Anthropic role. These are the fields ahead of the `Condition` block:

```json
"Sid": "AllowAnthropicCMEKCrypto",
"Effect": "Allow",
"Principal": {
  "AWS": "arn:aws:iam::915198916910:role/anthropic-cmek-client-us"
},
"Action": ["kms:Encrypt", "kms:Decrypt"],
"Resource": "*"
```

The grant is subject to two conditions: `StringEquals` on `kms:EncryptionContext:anthropic:org_uuid` for your Anthropic organization ID, and `StringEqualsIfExists` on `kms:EncryptionContext:anthropic:compartment_uuid` for the compartment IDs that identify the allowed workspaces.